To tell a merged change from a proposed one, the developer of a chess-coaching site had planned to pass a home-made label from each GitHub Actions job. GitHub's signed identity token already carries that information.

Workload Identity Federation (WIF) exchanges the token for a short-lived Anthropic access token for the Claude API, and its federation rule matches the token's `sub` claim. That claim begins with `repo:<owner>/<repo>:` and its ending reflects the trigger:

| Trigger | `sub` value |
|---|---|
| Push to a branch | `repo:<owner>/<repo>:ref:refs/heads/<branch>` |
| Pull-request run | `repo:<owner>/<repo>:pull_request` |
| Environment-gated deployment | `repo:<owner>/<repo>:environment:<name>` |

A push to main in `your-org/your-repo` therefore produces `repo:your-org/your-repo:ref:refs/heads/main`. Setting the rule's `subject_prefix` to that string targets pushes to main, whose `sub` differs from that of pull-request runs and environment-gated deployments.